Claude for Microsoft 365, the Claude add-in for Word, Excel, PowerPoint and Outlook, lets a single conversation carry context from one app to another. A user can build an analysis in Excel and then hand it to PowerPoint to produce the slide. In the same way, a memo written in Word can serve as the source for a draft reply in Outlook.